**Stopping an agent from building on a failed step**

Step five of a desktop task goes wrong if step four silently failed and nobody looked. A Claude model, Claude Opus 5.5 for example, will at times move ahead as though its last action worked without inspecting the outcome. Adding this text to the prompt is a way to prevent that:

```text
After each step, take a screenshot and carefully evaluate if you have achieved the right outcome. State in one sentence what the screenshot shows and whether the step succeeded. If it didn't, try again. Only when you confirm a step was executed correctly should you move on to the next one.
```

The technique applies to the computer use tool on the Claude API.